**Four Zoom Video SDK web error types**

`INVALID_OPERATION`, `INTERNAL_ERROR`, `OPERATION_TIMEOUT` and `INSUFFICIENT_PRIVILEGES` are among the error types in the Zoom plugin's Video SDK web error reference. `INVALID_OPERATION` means a duplicated operation, commonly from calling the same method twice. `INTERNAL_ERROR` means the service is unavailable, commonly because of network issues. `OPERATION_TIMEOUT` means the call timed out, commonly on a slow connection. `INSUFFICIENT_PRIVILEGES` means host or manager rights are needed, and its common cause is that the caller is not authorized.